**Leaving room in the output limit**

For a restaurant group's menu-planning tool, Kofi sized the output cap tightly around the short recommendations he wanted back. Now he is about to let Claude reason before it answers, and he wonders whether that old cap still fits.

He should raise it. With extended thinking on Claude Sonnet 5.5, thinking tokens count toward `max_tokens` in a Messages API request, so the limit has to cover the reasoning as well as the visible reply. The Claude Cookbook notebook on extended thinking with tool use leaves headroom by setting the value to 16000. Kofi can follow that pattern in the Anthropic Python SDK:

```python
MAX_TOKENS = 16000

response = client.messages.create(
    model="claude-sonnet-5-5",
    max_tokens=MAX_TOKENS,
    thinking={"type": "adaptive", "display": "summarized"},
    output_config={"effort": "xhigh"},
    messages=[user_message],
)
```

How hard Claude thinks is set separately, through `effort` in `output_config`.